**All I saved in my database is the ID of a file I uploaded to Claude's Files API. Do I have to list everything and search for it just to see its name and size? I'm using the TypeScript SDK.**

There is a direct lookup. Pass the file ID to `client.files.retrieveMetadata`, which returns the metadata for that single file:

```typescript
import Anthropic from "@anthropic-ai/sdk";

const client = new Anthropic();

const meta = await client.files.retrieveMetadata("file_011CNha8iCJcU1wXNR6q4V8w");
console.log(meta.filename, meta.size_bytes);
```

The name is in `meta.filename` and the size in bytes is in `meta.size_bytes`. Replace the sample ID with the one from your database. The method is available on `client.files` in Anthropic TypeScript SDK 0.119.0 or later, and it needs no beta header.